Get project details returns one of three kinds of answer when used to verify a delete of a project in claude.ai's new projects experience (`is_coordinated: true`). If this Compliance API endpoint (Claude Enterprise only) returns the project, it is not deleted yet. If it returns 404 and a read such as List projects returned the project just before the delete, the project is usually gone. A 403, or a 404 without that earlier read, does not show whether the project is gone.